**I searched our primary model settings for Opus 4.8 plus fast mode. Anywhere else to look?**

*Cleaning up after the fast mode removal. No request names `claude-opus-4-8` as its main model, so I think we're finished.*

Look at your fallback configuration too. Fast mode (`speed: "fast"`) was removed for Claude Opus 4.8 on November 30, 2026, after which that model returned an error for requests sent with the setting. Anthropic's announcement called out fast mode requests that can fall back to Claude Opus 4.8, and told developers to check that model's fallback entry.

The thing to review in that entry is `speed`. The Fallback with fast mode page states what to set, and it covers both server-side fallback and the SDK middleware, so follow the part that matches the mechanism you use.